**Q: We're hosting a user meetup and I always end up with feedback scattered across notes. Has the Claude Code team dealt with something like that?**

It has, according to Kevin Martin's December 16, 2026 article on the team's use of Artifacts. In October the Claude Code team hosted some members of the Claude Code community at its office to hear directly how they used the product and how it could improve. As guests gave feedback, the team had Claude add it to one artifact, which the article describes as a temporary catch-all. By the end of the night the feedback was in one place and organized by category, so the team could identify common themes and start acting on them.